Ongoing EU discussions and guidance are expected to change one tool that Claude users can add for simulating fund classifications under SFDR 2.0, the European Commission's proposed framework. Its maker calls it a live tool and says that it will evolve as more is learned from those discussions and that guidance. The statement comes from Clarity AI, about the Clarity AI plugin in the Claude marketplace.